**I'm writing types for the Messages API response. Should `stop_details` be nullable, and when is it populated?**

Make it nullable. On a standard Claude Messages API request, `stop_details` is `null` for every stop reason except `refusal`. With a refusal, it's an object identifying the policy category behind the decline. A normal completion looks like this:

```json
{ "stop_reason": "end_turn", "stop_sequence": null, "stop_details": null }
```

One exception belongs in your types. When a request enables Resumable Messages, which are in beta, every response has `stop_details`, and the object's `type` repeats the `stop_reason` value. A non-null `stop_details` on such a request therefore says nothing about a refusal by itself, so branch on `stop_reason`.